**Reading each message, then getting the final one**

Code that handles every message of a tool-using conversation and also needs the last one can do both with the beta tool runner in the Anthropic TypeScript SDK. Iterate the `BetaToolRunner` returned by `toolRunner()` using `for await`, and afterwards call the method that waits for completion and resolves to the final message. That method is `BetaToolRunner.done()`.

```ts
for await (const message of runner) {
  console.log('Message:', message);
}
const finalMessage = await runner.done();
```